The night before a board meeting, a nonprofit's treasurer learns that the expected growth in donations needs revising. The old assumption sits in her spreadsheet, but it also feeds a chart in her slides and a figure in her written memo, and she worries about leaving one of them out of date.

With Claude for Microsoft 365, the change can travel across all three documents, because Claude works across open files. She keeps the Excel spreadsheet, the PowerPoint deck and the Word memo open side by side. When she adjusts the assumption in Excel, the chart in PowerPoint and the number in the Word memo update automatically. Having the files open is what lets the changes flow between them.